**Checking on background sessions without reading transcripts**

With several Claude Code background sessions running, you can learn where each one stands from one line of text per session. A busy session's line describes its current activity as the session reports it, such as `Adding swept-AABB checks to CollisionSystem`. A session that is blocked displays its question, such as `double jump or wall climb?`. These lines are the row summaries in agent view, written by a Haiku-class model. Run `claude agents` to see them; the feature is in research preview.